`requires_action` in Claude Managed Agents means the agent is waiting on the caller. What it needs is either a tool confirmation or a custom tool result. The troubleshooting list of the launch-your-agent skill for Claude Code puts it as "the agent is waiting on YOU" and gives a two-step response: read the last events, then answer.